Ravi wrote team instructions telling Claude Code to pick up an earlier helper agent by passing `resume` to the Agent tool. After an update in mid-March 2026, that step no longer worked, and he needs the current way to continue a helper he already started.

The change came in Claude Code 2.1.77 (March 17, 2026), when the Agent tool stopped accepting a `resume` parameter. The replacement for continuing a previously spawned agent was the `SendMessage` tool, addressed to that agent's ID:

```
SendMessage({to: agentId})
```

A stopped agent is no obstacle: in that same release, `SendMessage` began auto-resuming stopped agents in the background instead of returning an error. Ravi removes `resume` from his instructions and refers to `SendMessage` instead.